The two non-blocking prerequisites in a Claude Enterprise deployment are a group naming convention and an identified billing owner. Neither holds up group setup. The naming convention for Claude groups can run in parallel; it is easy to agree on before groups exist, and renaming later just needs a resync. The billing owner is needed for the contract and for the spend decisions, and identifying that person can wait until the spend decisions come up.